Exported sales data and pasted customer reviews are enough for Claude to assemble a small business's weekly marketing page, and it can draft a content calendar, captions, and design briefs as well. For connected work, 16 tools are supported: Apollo, Canva, Clay, Gmail, HubSpot, Intuit Mailchimp, monday.com, Notion, PayPal, Shopify, Square, Stripe, TikTok, Trello, Zoho CRM, and Zoho Desk. These connectors serve `/marketing-monday` and `/social-content-engine`, the pair of marketing workflows in Anthropic's Claude for Small Business.